**Q: Can an enterprise customer bring their own OAuth client to my MCP server in Claude, or are they stuck with mine?**

They can supply their own in two cases. The first is a listing that asks for credentials entered at connection time, where each customer provides its own OAuth client. The second is a custom connector, meaning your server added to Claude by URL: the administrator who adds it can enter an OAuth client ID registered with you. The client secret is optional in that dialog and is needed only if your authorization server requires confidential-client authentication.

Otherwise, the default is that enterprise customers connect through the same OAuth application as everyone else, with access scoped by your service's per-user permissions.